Different squads at a music-streaming company each chose where their Claude requests run. A platform engineer has been reading their configuration files to work out the overall picture, but configuration shows intent and she wants recorded usage.

The `inference_geo` dimension of `/v1/organizations/usage_report/messages`, in the legacy Usage and Cost API, tracks data residency controls and is useful for verifying geographic routing across an organization. She can split the report with `group_by[]=inference_geo`, or keep one geo with `inference_geos[]`, which takes `global`, `us` or `not_available`:

```bash
curl "https://api.anthropic.com/v1/organizations/usage_report/messages?\
starting_at=2026-02-01T00:00:00Z&\
ending_at=2026-02-08T00:00:00Z&\
inference_geos[]=us&\
group_by[]=model&\
bucket_width=1d" \
  -H "anthropic-version: 2026-10-21" \
  -H "x-api-key: $ANTHROPIC_ADMIN_KEY"
```

Models released before February 2026 report `not_available`. The endpoint requires a Claude Console organization and Admin API credentials; the beta Usage and Cost Analytics API is recommended for new integrations.